**Glossary: the vocabulary of vaults in Claude Managed Agents**

**Vaults and credentials.** These are the two authentication primitives in Claude Managed Agents. A developer registers third-party credentials one time and refers to them by ID when creating a session. That spares the developer from operating a secret store, from sending tokens with each call, and from losing track of which end user the agent acted for.

**Beta status.** Vaults use the beta header `managed-agents-2026-04-01`. They are in beta on the Claude API, Claude Platform on AWS, and Claude Models on Google Cloud (Anthropic managed).

**Vault.** A vault is the collection of credentials associated with one end user. It takes a `display_name` and optional `metadata`, which links it to your own user records. In Python:

```python
vault = client.beta.vaults.create(
    display_name="Alice",
    metadata={"external_user_id": "usr_abc123"},
)
```

**Vault record.** The create call returns the complete record: `type` (the value `"vault"`), `id` (for example `"vlt_01ABC..."`), `display_name`, `metadata`, `created_at`, `updated_at` and `archived_at`.

**Credential category.** Two categories exist. MCP credentials have the types `mcp_oauth`, `static_bearer` and `wag`. Environment variables have the type `environment_variable`, which is not yet supported with self-hosted sandboxes.

**`mcp_server_url`.** This field is the key of every MCP credential. When the agent connects to a server at that URL during a session, the token is injected automatically.

**`wag`.** The name stands for workload authorization grant. You store no token with this MCP credential type, and the agent calls an OAuth-protected server under its own identity rather than as a user.